Wei is writing a small HTTP wrapper for his company's admin tooling and needs to decide which Anthropic-specific headers the function that caps a Claude Enterprise member's spending should let callers pass.

For Set Spend Limit, the Claude API method `POST /v1/organizations/spend_limits` in the beta organization reference, two headers are defined and both are optional. `anthropic-version` is a string, and `anthropic-beta` is an array of AnthropicBeta values. Wei can make both optional arguments in his wrapper. This request sets `anthropic-version` and leaves out `anthropic-beta`:

```bash
curl https://api.anthropic.com/v1/organizations/spend_limits \
    -H 'Content-Type: application/json' \
    -H 'anthropic-version: 2026-10-21' \
    -H "Authorization: Bearer $ANTHROPIC_API_KEY" \
    -d '{
          "amount": "50000",
          "scope": {
            "type": "user",
            "user_id": "user_01WxYzAbCdEfGhJkMnPqRsTu"
          },
          "period": "monthly"
        }'
```